**`skill.name` on `claude_code.cost.usage`**

`skill.name` records the skill active for a request on Claude Code's OpenTelemetry cost counter, `claude_code.cost.usage`. The Skill tool or a `/` command sets it, and a spawned subagent inherits it. Built-in, bundled, user-defined, and official-marketplace plugin skill names appear verbatim. Third-party plugin skill names can be replaced with `"third-party"`, although from v2.1.348 they can appear verbatim when `OTEL_LOG_TOOL_DETAILS` is unset. The attribute is absent when no skill is active.